# How the payroll-prep Skill Totals Hours

Payroll-prep is a skill, meaning a set of written instructions for Claude, in Anthropic's small-business plugin, which lives in the GitHub repository anthropics/knowledge-work-plugins. Once timesheets are collected, the skill's third step has Claude add up the hours.

**Six categories at three levels.** Claude computes regular, overtime, double time, PTO (paid time off), holiday and unpaid time. It does this for each person first, then for each crew, and finally for the payroll run as a whole.

**Choosing the overtime rule.** The skill notes that overtime rules vary by state and by how the business classifies its people, and that getting them wrong underpays someone. Claude is therefore told to use the rule the business owner has stated. If the owner has not stated one, Claude applies the plain weekly-overtime default and says which rule it applied.

**Awkward calculations.** The edge cases are covered in a companion file, `reference/anomaly_rules.md`. They are a pay rate that changes in the middle of a week, a day split across multiple jobs, and a shift that crosses midnight. The same file holds the full anomaly check that Claude runs in the following step.

**Gaps stay gaps.** A punch is a recorded clock-in or clock-out. The instruction on missing ones is set in bold: "Never fill a missing punch with an assumed time." When a shift has a clock-in but no clock-out, the skill treats its hours as unknown, and unknown hours are what Claude reports for it.